Ines maintains a small collection of internal tools for a publishing house and has been asked to add one that converts documents. The repository already holds other tools and shared helper functions, and she wants the new one written with those in view.

A document conversion tool is a good case for the planning-first workflow in Claude Code, in which Claude reads context, then plans, then implements. Ines first asks Claude to examine the existing tool examples and the helper functions. Next she asks it to plan out the implementation steps for the converter, telling it specifically not to write code yet. Finally, with a solid plan in hand, she requests the actual code. By that point Claude is working from the files it examined and the plan it produced, so the converter is built on both.